**Tracing a bump nobody signed off**

A budget owner at a game studio notices that one programmer's Claude cap is higher than last week. No manager recalls approving it, and she wants to find the request behind the change.

List Effective Spend Limits (`GET /v1/organizations/spend_limits/effective`, Claude API, for Claude Enterprise organizations and not Claude Console ones) reports this in a row's `auto_raise` field. When present, it holds three values: `expires_at`, `reverts_to` and `spend_limit_increase_request_id`. The last is the tagged ID, beginning with `slir_`, of the spend-limit increase request whose automatic approval set the limit.

The field is `null` unless two conditions hold together. The row's `source`, the scope the limit comes from, must be the member's own per-user limit (type `user`), and that limit must have an automatic raise. A limit inherited from a group or the organization shows `null`.